`ant` 2.17.0 and later report an error when `ANTHROPIC_PROFILE` names a profile that doesn't exist. Here `ant` is the Anthropic CLI for the Claude API, and a profile is a login saved by `ant auth login`. There is one exception: the missing profile is not an error if `ANTHROPIC_API_KEY` or `ANTHROPIC_AUTH_TOKEN` is set in the environment. With neither variable set and no profile called `typo`, this command fails:

```sh
ANTHROPIC_PROFILE=typo ant models list
```